A platform engineer at a retail company writes an internal tool that calls Claude in the staging, production, and experiments workspaces and also calls admin endpoints. She has been juggling a separate credential for each and wants fewer secrets to manage.

Personal keys and service account keys, created in the Claude Console, act as a person or as a service account with that account's permissions. Either kind can be scoped in one of two ways: to a single workspace or to the organization.

Organization scope suits her tool. Such a key works on admin endpoints, and it works in any workspace where its account is a member and can use the API. She creates a service account key scoped to the organization and confirms that the service account is a member, able to use the API, in all three workspaces.

A job that touches only production can use a key scoped to that one workspace.